Searching label text for "5.6", a genealogy site's monitoring page concludes that Claude Opus 5.6 has no throughput ceiling listed. The search targets the wrong field. In the Rate Limits API, a group's `display_name` is just a label and may not name every model that the entry covers; the `models` list is the complete membership.

Anthropic's example response from `/v1/organizations/rate_limits` shows this twice. Under the label "Claude Opus 5.5", `models` is `["claude-opus-5-5", "claude-opus-5-6"]`, so those two share one set of limits. The "Claude Opus 4.x" label stands for five strings: `claude-opus-4-5`, `claude-opus-4-5-20251101`, `claude-opus-4-6`, `claude-opus-4-7` and `claude-opus-4-8`. The monitoring page should search `models`, or pass the model string as the `model` query parameter on this endpoint. The call needs Admin API credentials.